Long-running Claude for Government sessions can end right after an administrator saves a new sign-in limit, because the clock runs from each member's original sign-in rather than from the change. Any session older than the new limit closes once the change reaches it, and a sign-in prompt follows. Whether the member must actually authenticate again or goes straight through is up to the agency's identity provider. The setting that behaves this way is **Maximum session length** on the admin portal's **Config** page.